# Handover note: adding Claude Tag to Terraform code that already manages a Claude Console organization

You inherited a repository that uses the Anthropic Terraform provider for our Claude Console organization, and you are about to add Claude Tag, a beta available only to Claude Enterprise organizations. Here is what transfers and what does not.

Our existing provider block does not cover it. A Console organization and an Enterprise organization are two separate things, so the repository needs a second provider block, one for each, set up with the provider's multiple identities feature.

The new block wants two values that agree with each other. `organization_id` holds the Enterprise organization's ID, which appears as **Organization ID** on the **Settings > Account** page of claude.ai while that organization is active. The credential is an Enterprise Admin API key for that same organization. If you supply a key that belongs to some other organization, the organization pin stops the provider.

Do not copy our `anthropic_workspace` blocks as a template for Slack. That resource manages a Claude Platform workspace and is unrelated to Claude Tag, despite the shared word. The settings of a Slack workspace go in `anthropic_beta_claude_tag_slack_workspace`.

You can skip header configuration. The Claude Tag API uses the beta header `experimental-claude-tag-2026-10-21`, and the provider sends it without being told to. The API's other rules reach you unchanged, though: its setting values, its rate limits and its error codes all apply to Terraform runs, so keep them in mind when an apply is rejected.